**Q: I opened `skills/triage/references/deploy-rollout.md` in the On-Call Kit and it cites incidents like INC-142. Those are real Anthropic outages, right?**

No. The file, in the GitHub repository anthropics/oncall-kit, states that its content is fictional example material from the kit's webshop-CI universe, and that covers the INC numbers. Teams are meant to replace it. It is a triage reference written as a deep worked example, showing what such a file looks like after a quarter of incidents. Your own reference starts thinner, and the other references in the same directory show the medium shape. It then grows by pull request as entries from `lessons.md` graduate into it.